**Q: We sync our directory to Claude for Government over SCIM, and I see names under "Synced, not routed." Are all of those people locked out?**

Not necessarily. **Synced, not routed** sits in the **Provisioning rules (SCIM)** section of the Identity and access page, which the console shows once SCIM is connected. It lists directory entries that are not yet linked to an account.

What that means depends on the person. Someone who already has an account keeps signing in. A new person on the list can sign in once either kind of routing rule handles them: a sign-in rule, which runs each time a person signs in, covers them, or a provisioning rule, which matches on synced directory groups, places them in an organization.